Tomás runs IT for a chain of bike shops. He has created a read-only Snowflake user so that Claude can answer inventory questions in the store managers' channel, but he isn't sure what secret to hand over or whether he can set it once and forget it.

The Claude Tag Snowflake connector takes a programmatic access token generated for that dedicated user. Tomás opens Snowsight, Snowflake's web interface, goes to **Governance & security** and then **Users & roles**, and generates the token for the user there. Snowflake's guide to these tokens is at https://docs.snowflake.com/en/user-guide/programmatic-access-tokens.

He can't treat it as permanent: these tokens expire after 15 days by default. Tomás should plan to rotate the credential, so he adds a recurring reminder to his calendar ahead of the expiry.